"Open" describes both calls and scripts in Claude Managed Agents sessions with async tools (beta), where a script is short code that the agent writes to call tools. A call is open until it has a result. A script is open until the server ends it, or until its code has completed and none of its calls is open.